Which page does a user sign off on when a hillclimb eval in the Claude API skill has both a custom chart page and the builder's output? Extra pages exist only where a guide calls for one or the user wants something missing, which with the lite report means a chart, an on-page diff or a dashboard; an existing viewer the user prefers is used instead of building one. These supplements do not take over. The deliverable and the `build-eval` grading sign-off both remain `report.html`.